A chief financial officer at a manufacturing group has watched earlier software overhauls run long before delivering anything useful. Before approving another, she wants to know what would make results arrive sooner, and whether help exists beyond the tool itself.

Anthropic's code modernization page for Claude Code makes two claims about time-to-value, the interval before an investment begins to pay off. First, under "Proven methodologies," Anthropic says the offering accelerates time-to-value with proven approaches in three areas: modernization, refactoring (restructuring existing code), and mitigating technical debt (the accumulated cost of outdated or expedient code). Second, it says its ecosystem partners help provide comprehensive solutions that accelerate time-to-value further. The officer thus has two levers in Anthropic's account: established methods for the work itself, and partners who extend Claude Code into a fuller solution. Both are Anthropic's own claims about its offering.